A QA analyst who works mostly without a mouse and zooms her browser far in is asked to draft a checklist so that a new internal app works for people like her. She finds a compact list in the Canopy build plan, the specification for a JIRA-like app in Anthropic's archived riv2025-long-horizon-coding-agent-demo repository. Its accessibility requirements cover six points. Color contrast must meet the WCAG AA minimum, 4.5:1 for text. Every interactive element shows a visible 2px focus ring. The full app is navigable by keyboard. All controls carry ARIA labels for screen readers. Motion respects prefers-reduced-motion. Font scaling works up to 200% zoom. Her own habits are addressed by three of these: the keyboard navigation, the focus ring that shows her position, and the 200% zoom.